**Leaving profile installation to the MDM in a Claude Desktop deployment**

Administrators deploying Claude Desktop to Macs should keep profile installation in the hands of their MDM rather than their users. Apple provides a restriction for this that takes effect on macOS 13 and later, with the side effect that users are also blocked from installing certificates on their own. To turn it on, give the value `false` to `allowUIConfigurationProfileInstallation`.